**`--git-ssh-rewrite ssh.bitbucket.org`**

This flag value makes a Claude Code self-hosted runner (public beta, Team and Enterprise plans) clone Bitbucket Cloud repositories over SSH. Update the runner to v2.1.335 or later first, then add the flag and remove `--git-ssh-rewrite bitbucket.org` if it is present. Allow egress to `ssh.bitbucket.org` on port 22 and put its host key in the runner's `known_hosts` file. If the SSH config has a `Host bitbucket.org` block, copy everything except `HostName bitbucket.org` into a `Host ssh.bitbucket.org` block. Runners that already pass `ssh.bitbucket.org` or `altssh.bitbucket.org` without `bitbucket.org` need only the update.